**Does the worker have to be online first?**

Order of startup is forgiving for self-hosted sandboxes in Claude Managed Agents (beta). A session started while zero workers are connected to the environment stays queued, and it waits there until one of your workers claims it. A worker here is the process you run to serve the environment's queue and execute tool calls locally. In Python, with `client` as an `anthropic.Anthropic()` instance, the call that starts such a session takes the agent and environment IDs:

```python
session = client.beta.sessions.create(agent=agent_id, environment_id=environment_id)
```